Getting a status report from a law school clinic's case notes to a court takes three steps in Anthropic's legal-clinic plugin: the document is drafted, the professor reviews it, and it is filed per clinic procedure. Only the first step is performed by the plugin's `status` skill, found in the claude-for-legal GitHub repository, which lists filing with a court among the things it does not do.